**Q: One of my platers has been silent well past the deadline, and an inbox search turns up nothing. Surely Claude for Manufacturing marks them as declined at that point?**

It doesn't. In the supplier-quote-request skill, a supplier never moves to `declined` for going quiet; that status needs a written statement that they will not bid. With M365 connected, the inbox may be searched read-only for the event reference, but a miss is reported as *no reply found by search*, and nothing is inferred from it. What you get is the number of days past due, computed in code from today's date and the due date and placed in the figures block, where the skill lists its computed numbers.